After storing a key for its ticket scanner service, a concert venue's developer considers also adding the host to Claude's permitted destinations, just in case. There is already a broader key that covers the same host.

In Claude Tag, both overlaps have consequences, although the Claude Tag API (beta, Claude Enterprise organizations only) accepts them. It returns `409` only for credentials in a Bundle with identical hosts and path prefixes, or for a host covered by a read-only credential.

If several credentials match one request, Claude Tag sends whichever ranks first in the order of precedence. Among credentials at the same level, there is no way to pick the winner. If a credential and an allow entry match the same request, that request can lose its credential in some channels. The developer should skip the allow entry for those requests and narrow the two keys so they don't compete.